**Why would shuffling the case order change my Claude coding agent's eval scores?**

Order-dependent results are one effect of state shared between trials. Each trial, meaning each (case, rep) pair of a test case and a repetition, should start from a fresh, isolated environment. Nothing from a previous trial should remain: no files, rows, git history, env vars or cached results. Leftovers also do two other kinds of damage. One case's side effects leak into another case's score, and an agent can read hints from an earlier run, such as a fix still visible in the git history. Check what survives between trials, including between repetitions of the same case, and start each one clean.